When Anthropic has verified the identity of a plugin's developer, the Claude marketplace shows "Verified" as that plugin's developer tier. Flowganise Pty Ltd is named as the maker of one plugin carrying this tier, a tool that links Claude with a website and its ads to show where customers are being lost. The plugin is called Anry.